A collections clerk at a building-supply company returns from leave to find a bill in dispute. She needs the bill itself and the exchange about it, and her team keeps its records on the Monk Finance Platform.

Four tools in the Monk MCP server concern invoices and conversations. The server is a Claude marketplace plugin that lets AI assistants connect directly to a Monk instance, and its listing names these:

```
get_invoice
list_invoices
get_invoice_conversation
list_ar_conversations
```

Two of them, `get_invoice` and `list_invoices`, are named for invoices. The other two, `get_invoice_conversation` and `list_ar_conversations`, are named for conversations. By name, `get_invoice` and `get_invoice_conversation` match the two things that the clerk is missing. The listing says that work through the server is done with natural language, so she can state her request in plain words.